**Worked example: reading cache writes by duration**

Claude's prompt caching offers two lifetimes for a cached prompt prefix. The default is 5 minutes. For cases where that is too short, a 1-hour duration is available at additional cost, on all platforms that support prompt caching. A request asks for it with `"cache_control": {"type": "ephemeral", "ttl": "1h"}`.

Suppose a response returns this usage:

```json
{
  "usage": {
    "input_tokens": 2048,
    "cache_read_input_tokens": 1800,
    "cache_creation_input_tokens": 248,
    "output_tokens": 503,
    "cache_creation": {
      "ephemeral_5m_input_tokens": 148,
      "ephemeral_1h_input_tokens": 100
    }
  }
}
```

The `cache_creation` object breaks the written tokens down by lifetime. Here 148 tokens went into 5-minute entries and 100 went into 1-hour entries. Adding them gives 148 + 100 = 248, which is the value of `cache_creation_input_tokens`. That field always equals the sum of the values inside `cache_creation`.

A developer who asked for no 5-minute writes may still find a count in `ephemeral_5m_input_tokens`. Server tools such as web search account for this, since server tool results are cached automatically.

The 1,800 tokens in `cache_read_input_tokens` were retrieved from the cache. If that figure were unexpectedly zero, two early checks would be whether the call came within the cache lifetime and whether the cached content met the minimum token count for the model and platform.

The 503 output tokens were generated just as they would have been without caching. Prompt caching has no effect on output generation, and the response is identical either way.